Users who want to be asked before Claude looks at their recent terminal commands or open tabs in VS Code get that behavior in two modes, Manual and Accept edits. Three other modes carry no such guarantee, since Claude might perform the lookup without asking in Plan, in Bypass permissions, or in Auto, the default. These mode differences apply to the Claude VS Code extension, as set out in Anthropic's Dec 13, 2026 entry "Ask about your VS Code terminal."